Tech Innovation, a theme in the theme-factory skill of Anthropic's anthropics/skills GitHub repository, names five kinds of content under its "Best Used For" heading. They are tech startups, software launches, innovation showcases, AI/ML presentations and digital transformation content. The theme file, `skills/theme-factory/themes/tech-innovation.md`, gives this list after the color palette and the typography.